An in-progress values workshop in the Model Context Protocol (MCP) project is meant to end up as a public artefact, placed under `docs/community/`. Getting it there belongs to a wider task, caring for MCP's stated community values. That task sits within the scope of the Governance Working Group, whose charter lists it under the name Community Values.